**Welcome note for an engineer joining a Claude ticket routing project**

Hi Tomás,

You are taking over the work of routing our online store's support tickets with Claude, so here is what to arrange in your first days.

On the technical side you need two things: the Anthropic SDK installed, and a credential for the Claude API. CLI sign-in is an option for work on your own machine, and Workload Identity Federation is an option for a service.

On the support side you also need two things. The first is access to our existing ticketing system, and access alone is not enough, since you have to be familiar with it too. The second is a sample set of historical support tickets, which you will use for testing.

Please hold off on automating until you have studied how the support team routes tickets now. Ask what decides which SLA (service level agreement) or service offering applies, and whether routing chooses the support tier or the product specialist. Find out which automated rules or workflows are already running and where they break down. Watch what happens to ambiguous tickets and edge cases, and learn how priorities get set. What you learn about human decisions will make your work with Claude better.

After that, draft the user intent categories, meaning the labels for what each customer is asking. Three of Anthropic's example categories are a useful start for a store:

- **Order-related:** order status inquiries, shipping information, returns and exchanges, order modifications
- **Service request:** installation assistance, upgrade requests, maintenance scheduling, service cancellation
- **Account management:** password reset, account access issues, billing inquiries, subscription changes

Notice that subscription changes sit under account management while service cancellation sits under service request. Ask the agents how they tell those two apart today.

Glad to have you here,
Renée